**Q: We get multi-line RFQs where I'd bid two lines and pass on the third, and half the time a spec is missing. How does the bid recommendation in Claude for Manufacturing cope with that?**

Step 5 of the `rfq-to-quote` skill returns a provisional bid/no-bid per line as well as overall, with its reasoning and the specific unanswered questions that would change it. When lines deserve different answers, the RFQ is marked `partial`, with a `line_recommendation` for each line. The estimator confirms or declines at Gate 2, per line where the lines differ.

Missing specs don't hold it up. Step 5 never waits for answers, because most RFQs arrive with at least one gap and blocking would stall the chain on nearly all of them.